**Worked example: three edits to a Claude Tag Bundle**

Suppose a Claude Tag Bundle grants Claude write access to one GitHub repository, called A here, and read-only access to two others, B and C. Its repositories are changed through Update Bundle Repositories, a beta organization endpoint in the Claude API:

```
POST /v1/organizations/claude_tag/bundles/{bundle_id}/repositories
```

**First edit: promote B to write access.** Moving a repository from one list to the other requires both lists in the request. The administrator sends a write list containing A and B, along with a read-only list containing C.

**Second edit: remove all read-only access.** The administrator sends an empty read-only list and leaves the write list out. Because an empty list clears the list it is sent for, C is removed. Sending null would have had the same effect. The omitted write list is unchanged, so A and B keep write access.

**Third edit: two updates to the same list.** One administrator sends a write list containing only A. Afterward, a colleague sends a write list containing only B. The endpoint's rule is that the later of two updates wins, so the Bundle's write list ends up holding B.

| After | Write access | Read-only access |
|---|---|---|
| Start | A | B, C |
| First edit | A, B | C |
| Second edit | A, B | none |
| Third edit | B | none |